**`addSpanProcessor(...)` and `tracerProvider.close()` for console tracing**

`addSpanProcessor(...)` on `SdkTracerProvider.builder()` takes `SimpleSpanProcessor.create(LoggingSpanExporter.create())` to print each Anthropic Java SDK span to the console. The provider is registered before the first call to be traced, and `tracerProvider.close()` follows the traced calls.

```java
var tracerProvider = SdkTracerProvider.builder()
    .addSpanProcessor(SimpleSpanProcessor.create(LoggingSpanExporter.create()))
    .build();
OpenTelemetrySdk.builder()
    .setTracerProvider(tracerProvider)
    .setPropagators(ContextPropagators.create(W3CTraceContextPropagator.getInstance()))
    .buildAndRegisterGlobal();

var client = AnthropicOkHttpClient.fromEnv();
// ... make calls ...
tracerProvider.close();
```